**Plugin folders in a git-hosted marketplace (Claude Desktop on 3P)**

A plugin folder, such as `plugins/expense-policy`, holds one plugin inside the git repository that hosts an organization's plugin marketplace. Every plugin gets a folder of its own. The contents have to be committed as regular files. Claude Desktop on 3P doesn't fetch git submodules, and it doesn't fetch files stored in Git Large File Storage (LFS), so plugin content kept in either form won't reach devices.